**Reaching 1M tokens with Opus 4.6 or Sonnet 4.6 on the Invoke API**

Unlike Sonnet 5 and later or Opus 4.7 and later, which have the 1M token context window by default on Amazon Bedrock, Opus 4.6 and Sonnet 4.6 need an explicit choice in Claude Code. People who pin either model with the setup wizard can accept the 1M context option shown there. People who pin by hand add a suffix to the end of the model ID. Both routes on the Invoke API select the model's `[1m]` variant.